**10 days and 21 days: which matters get a status request**

Two time windows govern whether a litigation matter is due for a check-in with outside counsel. Either more than 10 days have passed since the last update, or the matter's `next_deadline` falls within 21 days. Meeting one of them is enough, provided the matter is not closed and both `outside_counsel.firm` and `outside_counsel.lead` hold values in the log. Together these tests form the default filter of oc-status, the email-drafting skill in the litigation-legal plugin of Anthropic's claude-for-legal repository.